A video-game studio runs a main agent that triages bug reports and lists a helper agent for crash logs, which it hardly ever starts. The main agent's model supports async tools, yet creating a session fails with a 400 saying `does not support async tools`.

The check in Claude Managed Agents (beta, header `managed-agents-2026-04-01`) reaches beyond the main agent. When a session is created with async tools, the API examines the agent's model as it stands after any configuration overrides. It also examines the model of every predefined agent that the agent lists, including one the session never starts. The advisor's model is not checked.

The studio should read the model name in the message, then compare it with any overrides and with the crash-log helper's model. Choosing a supported model there, or omitting `async_tools`, resolves the error.